The note on a stalled flooring deal reads only that the client had some worries. Pavel, who owns the installation firm, cannot tell whether to cut the price, change the schedule or walk away.

The crm-autopilot skill in Anthropic's small-business plugin addresses this when Claude extracts fields from a sales call transcript during standing mode, its scheduled CRM sweep. The instruction is: "Quote the objection verbatim." A paraphrase loses the thing that made the objection useful.

The skill contrasts two versions. "It's not the price, it's that we'd have to shut down the floor for two days" is a specific problem the owner can solve. "Had concerns about implementation" is not. With the customer's exact words in the record, Pavel would see what is actually blocking the deal and could respond to that point.